The alts-brief skill in Anthropic's Claude for Financial Advisors plugin requires Claude to say which basis it used when comparing alternatives with the allocation target: net asset value (NAV) alone, or NAV plus unfunded commitment. Unless the advisor has already said which one the firm uses, Claude is to ask in the brief's close whether the firm counts unfunded commitment toward the target. The skill explains that this choice materially changes the answer.